How long should a change ticket stay open? A developer at a language-school franchise on Claude Enterprise has automation that swaps out networks for closed and newly opened branches, and it marks each ticket done as soon as the API call returns.

That is too early. After a write to the IP allowlist through the Claude Admin API (beta), changes can take up to 15 minutes to reach traffic. Removals are included, so a closed branch's range may keep working during that window, just as a new branch may still be blocked. In Claude Enterprise, some connections take longer than that.

The automation should hold the ticket through the wait and watch the franchise's applications for 403 responses. If an address was missed, it reads the list again and sends `POST /v1/organizations/ip_allowlist` with the full list, the missing range and the current `ip_ranges_version`.